Badger AI is described in the Badger Maps (Standard) listing in the Claude marketplace as "a new layer of intelligence" added to the Badger Maps platform that a field sales team already uses. Badger Maps presents the features as opt-in: a team chooses the ones that suit its workflow, with options ranging from AI-built routes to automated CRM updates. The company's stated aim is for Badger to handle the busy work so that reps can spend more time selling.